"Exploring AI's Impact on Your Curriculum", an exercise in Claude Academy's teaching AI Fluency course, asks the educator to examine skills and collaboration with Claude. The educator identifies which human skills become even more crucial as AI handles routine work, considers where human-AI collaboration could add the most value in the field, and discusses what new competencies students need in order to work effectively with AI in that discipline.